# The life of a Claude Managed Agents session, seen from the client

Claude Managed Agents is a hosted agent service: Anthropic runs the agent loop, and the agent's tools execute in a sandboxed container provisioned per session (or on your own worker, if the environment is `self_hosted`). A session is one run of an agent in an environment. The client code that drives a session passes through four stages.

**Creation.** Calling `sessions.create()` resolves the session's resources, such as repository and file mounts. A bad mount is therefore reported at this point, before the model has consumed any tokens. Creation does not itself provision the sandbox, so a successful call tells you that the resources resolved and says nothing about a container being up.

**Listening.** The client opens the session's event stream next. The stream has to be open before any work is requested.

**Kickoff.** With the stream open, the client sends the event that starts the work. That is either `user.define_outcome` with a rubric, which is the default for a job with one deliverable, or `user.message` for conversational work. A session gets one of the two and never both.

**Exit.** The client reads events until one of two signals appears. The first is `session.status_terminated`. The second is `session.status_idle` whose `stop_reason` is anything other than `requires_action`. An idle event that does carry `requires_action` is not an exit signal, and the loop keeps running.

The order of the middle two stages is fixed: stream first, kickoff second.